An auction platform drafts lot descriptions on the fly while bidding is live, and it pays extra for quicker text from Claude Opus 4.6. At a planning meeting on May 29, 2026, someone proposes leaving that integration alone until autumn.

That schedule was too slow. The speed option in use was fast mode, which generated output tokens faster at premium pricing. Fast mode for Claude Opus 4.6 was deprecated on May 28, 2026, with removal approximately 30 days after launch.

Anthropic's guidance was to migrate to fast mode on one of two models: Claude Opus 4.8 or Claude Opus 4.7. If the platform chose Claude Opus 4.8, it had to call the Claude API, because fast mode for that model was a research preview available on the Claude API only.